A logistics company is building an agent that writes and runs scripts to reconcile shipping manifests. The team hosts self-hosted Claude Managed Agents on its own Kubernetes cluster, and an engineer asks what stands between a command that the agent runs and the operating system of the machine underneath.

On Kubernetes, self-hosted Claude Managed Agents answers this with a sandboxed runtime. A sandboxed runtime is a container runtime that separates the agents' commands from the node's kernel, and the two options are gVisor and Kata. Anthropic recommends using one of them.

The logistics team should therefore check first whether its nodes can run gVisor or Kata, and pick one if they can. The standard container runtime, `runc`, is the fallback for nodes that can run neither. Under `runc` that separation is absent, and agents' commands share the node's kernel.